**Who can show up as the author of a memory change on Amazon Bedrock? I was also told that redacting a version wipes the author.**

Redaction leaves the author alone: redacting a version doesn't change `created_by`. In Managed Agents memory stores on Amazon Bedrock (beta), the `created_by` field of a memory version names who made the change, and it is one of five kinds of actor:

- `session_actor` is an agent's write through a memory tool.
- `person_actor` is a person who signed in through an identity provider, given by `issuer` and `subject`.
- `role_actor` is an IAM role, given by `arn` and `role_id`.
- An IAM user is a kind of its own.
- `root_user_actor` is the root user of an AWS account, given by `arn`.